**Q: Our admin added Linear to Claude Tag this afternoon, but we've had a long thread going since morning. Do we have to abandon it and start over to get tickets filed?**

You can keep the thread. New Claude Tag threads pick up the Linear connector on their own, but a thread that already existed needs a nudge: ask Claude to use the service by name. For example:

```text
@Claude use Linear to file a ticket for the bug we described above
```

This assumes the Linear connector is on in your channel. To confirm that, open a new thread there and ask `@Claude what can you access from this channel?`, then look for Linear in the list.